**A channel isn't named in any target of our Claude Tag Bundle, so it can't have that access. Correct?**

Not necessarily. Targets, a Bundle's attachments, come in two types in the Claude Tag API (beta, Claude Enterprise only). Each has a `btgt_` ID. A `slack_channel` target carries a `slack_channel_id` (`slch_...`), and a `slack_workspace` target carries a `slack_workspace_id` (`slws_...`):

```json
{
  "type": "slack_workspace",
  "id": "btgt_011CZkZuMc3dVk7xQpGw9StZ1CZkZxRe6gTk9uNyVs4adJ",
  "slack_workspace_id": "slws_011CZkZnWa7xPc3uJfZe5LgT",
  "created_at": "2026-09-12T08:17:02Z"
}
```

A workspace target like this one extends to the channels in that workspace, so your channel may be covered through it. Targets also don't reveal all of Claude's access. A Bundle attached to your Slack defaults, for example, has to be checked in claude.ai.